The access request for zero data retention (ZDR) on Amazon Bedrock, which lets a company offer ZDR to its own customers, runs against three time limits:

* **AWS CLI session:** at least one hour must remain, so pick a role that allows sessions longer than an hour.
* **Portal link with the application token:** it works for an hour.
* **Admin's work in Anthropic's Verification Portal:** signing in, linking the AWS account and accepting the terms must fit in 10 minutes after the portal opens.

Missing the 10-minute window means requesting access in AWS again.